The install command for the Anthropic PHP SDK, as used with Claude Managed Agents, is a single `composer require` that lists two packages:

```bash
composer require "anthropic-ai/sdk" "guzzlehttp/guzzle"
```

The first name, `anthropic-ai/sdk`, is the SDK. The second, `guzzlehttp/guzzle`, is Guzzle, added alongside it. Anthropic's PHP Managed Agents examples expect SDK version 1.0.0 or later, so it is worth confirming the installed version before running them.